For a lesson on repetition, a primary school art teacher wants a simple tile of squares and diamonds in three colors, and she wants a link to the finished file. She has added the MegaScenes Image Generator plugin to Claude and wonders which part of it covers her request.

That part is shape-composition-megascenes, one of the items included in the plugin. Its description says when it applies: "Use when the person wants a modular geometric pattern tile." It then tells Claude what to do, which is to assemble explicit shapes, repetitions, layout and palette with MegaScenes and give the person the tile's file link. The teacher's request fits that condition. Her squares and diamonds supply the shapes, her three colors supply the palette, and she can state how they repeat and how they are laid out. What the instruction says to hand back to her is the file link.